Referencing a vault through `vault_ids` brings managed token refresh with it. In Claude Managed Agents (beta), a vault contains stored OAuth credentials, and `vault_ids` is passed at session creation when the agent uses MCP tools that require authentication. For the credentials referenced this way, Anthropic manages token refresh on the developer's behalf. The developer's part is to create the vault, register the credentials, and pass the vault's ID when creating the session.